**The MSApps Python LSP plugin is marked "Verified" in the Claude marketplace. That means Anthropic built it, right?**

No. MSApps made the plugin, which gives Claude Python code intelligence through the Pyright language server. Verified is the plugin's developer tier, and the Claude marketplace explains the label this way: "Verified plugins come from developers whose identity Anthropic has verified." The label is therefore a statement about the developer: Anthropic has verified the identity of the developer behind MSApps Python LSP. If you are browsing the marketplace by category, MSApps Python LSP is listed under two of them, Engineering and Code.